Leaving no credentials behind is part of retiring a tunnel properly. The tunnel stack is shut down first, the tunnel is then archived through the Claude Console's **MCP tunnels** list, and the stored credentials are deleted last. That order makes up the teardown procedure for MCP tunnels on Claude Platform, a research preview feature, while removal in Claude Enterprise uses a different set of steps.